**Skills and workflow agents compared in `anthropic_beta_agents`**

Two parts of an agent returned by the `anthropic_beta_agents` data source, in the public beta Anthropic Terraform provider (`anthropics/anthropic`), pair an identifier with a version. The field names and types differ between them.

Skills are listed in `items.skills`. Each entry there has two read-only nested attributes, one named `anthropic` and one named `custom`, and both carry the same two fields.

Predefined workflow agents are listed in `items.multiagent.multiagent_20261001.workflows.enabled.predefined_agents`. They are saved agents that a workflow run's plan can use, each resolved to a specific version.

| Location | Identifier field | Version field |
|---|---|---|
| `items.skills.anthropic` | `skill_id` (String) | `version` (String) |
| `items.skills.custom` | `skill_id` (String) | `version` (String) |
| `items.multiagent.multiagent_20261001.workflows.enabled.predefined_agents` | `id` (String) | `version` (Number) |

The identifier is a String in all three rows, but a skill names it `skill_id` and a predefined agent names it `id`. The version field has the same name everywhere and two different types: a skill's `version` is a String, whereas a predefined workflow agent's `version` is a Number. All of these fields are read-only.

Inline agents, which are not saved, have neither an identifier nor a version in this part of the schema. The sibling attribute `items.multiagent.multiagent_20261001.workflows.enabled.inline_agents` reports only whether a run's plan can define them. It consists of two nested attributes, `disabled` and `enabled`, and no fields are listed under either one.